If a user types @ in Claude Desktop on 3P and sees no Google Drive or Box files although an administrator enabled the feature, two causes are worth checking. One is the managed server's search tool having the permission `ask` or `blocked` in `toolPolicy`. The other is `mcpPersistentAlwaysAllowEnabled` having the value `false`. Either one keeps files from being listed, even with `mcpFileMentionsEnabled`, the key for @ file picking in version 20.12914.0 or later, set to `true`.